**Can I use `input_tokens` alone to size my prompts?**

*I've long treated that field as "everything I sent" when planning costs and rate limits on the Claude API. We recently added `cache_control`.*

With prompt caching on, that reading is wrong. `input_tokens` covers only the tokens after the last cache breakpoint, the ones neither read from the cache nor used to create an entry. Everything before the breakpoint is reported in `cache_read_input_tokens` or `cache_creation_input_tokens`.

When caching is effective, `input_tokens` is typically far smaller than your total input. A request with 100,000 cached tokens and a 50-token question after the breakpoint reports `input_tokens` of 50. Keep this split in mind when you reason about costs and rate limits, and add all three fields when you want the full prompt size.